**Can I force Claude to wait for a slow job through `tool_choice`, or is the wait tool exempt from that?**

It isn't exempt. The wait tool (type `wait_20261101`, name `wait`), which lets Claude wait for results from async tools on the Claude API, counts as one of the request's tools. Where forced tool use is allowed, a `tool_choice` of `tool` can name it.

The same fact has a side effect if you use a `tool_choice` of `any`: the tool that gets picked can be `wait` rather than one of your custom tools. Both points hold only where forced tool use is allowed, and in either case your application must answer the wait call that comes back.